**Code review: a proposed `~/.claude/keybindings.json` for Claude Code**

The author wants keys for switching between panes drawn by mods, full-screen-height scrolling, clearing a selection, and voice dictation.

```json
{
  "bindings": [
    { "context": "Pane", "bindings": { "meta+n": "pane:next" } },
    {
      "context": "Scroll",
      "bindings": {
        "meta+u": "scroll:pageUp",
        "meta+d": "scroll:pageDown",
        "meta+c": "selection:clear"
      }
    },
    { "context": "Global", "bindings": { "meta+k": "voice:pushToTalk" } }
  ]
}
```

**`pane:next`: wrong context.** This action and `pane:previous` show the next or previous open pane. They apply in `Global` while more than one pane is open, and both are unbound by default. Move the binding to a `Global` block.

**`scroll:pageUp` and `scroll:pageDown`: wrong actions.** Despite their names, these scroll half the viewport height. The full-height actions are `scroll:fullPageUp` and `scroll:fullPageDown`, which have no default keys. Swapping in `scroll:halfPageUp` and `scroll:halfPageDown` would change nothing, since those unbound actions repeat the half-height behavior for vi-style rebinds.

**`selection:clear`: correct.** It clears the active text selection, ships unbound, and needs v2.1.234 or later. Copying needs no entry, because `selection:copy` already has Ctrl+Shift+C / Cmd+C. The whole `Scroll` block applies only with fullscreen rendering enabled.

**`voice:pushToTalk`: wrong context.** It is available in `Chat` when voice dictation is enabled. Its default is Space, held or tapped depending on the `/voice` mode.

Revised file:

```json
{
  "bindings": [
    { "context": "Global", "bindings": { "meta+n": "pane:next" } },
    {
      "context": "Scroll",
      "bindings": {
        "meta+u": "scroll:fullPageUp",
        "meta+d": "scroll:fullPageDown",
        "meta+c": "selection:clear"
      }
    },
    { "context": "Chat", "bindings": { "meta+k": "voice:pushToTalk" } }
  ]
}
```